The Claude Code Migration Kit's README states that the kit's prompts are reconstructions, not transcripts. They were generalized and reviewed against real production migrations, among them Bun's Zig→Rust port of more than a million lines (1M+). By the README's account the real artifacts were messier and more specific than the kit's versions: the "prompt" for the Bun port consisted of a 576-line rulebook, PORTING.md, and a one-sentence kickoff.